**launch-your-agent's recommendation on write-actions**

launch-your-agent, the Claude Code skill for building on Claude Managed Agents, recommends that v0 (the first version) only read, analyze and draft. It labels this a standing recommendation, "not a rule". Write-actions into external systems, meaning send, post, merge, delete or place orders, usually ship in a later version behind an `always_ask` permission gate once the founder trusts the output. A founder who explicitly wants one in v0 is not refused: the skill tells Claude to state the recommendation and the reason, then build it gated.